**Lecture notes: how the summary travels in threshold compaction**

Today's subject is the path a summary takes in threshold compaction, a beta feature of the Claude Messages API that a request enables with the `compact_20260112` edit.

**Why summarize at all.** The context window limit is one reason. The other is quality: as a conversation with Claude grows, response quality degrades. Swapping older content for a concise summary keeps the active context small.

**When it starts.** Unless the request sets its own threshold, the trigger is 150,000 input tokens.

**On the server.** The API notices that input tokens have reached the trigger, summarizes the conversation, wraps the summary in a `compaction` block, and continues the response with the compacted context.

**On the client.** One step remains for the application. It adds the response to the message history, as in this Python SDK line:

```python
messages.append({"role": "assistant", "content": response.content})
```

Because `response.content` is appended whole, any `compaction` block in it travels with the next request.

**Back on the server.** The API finds the block in the incoming messages, drops all content blocks that precede it, and picks the conversation up from the summary. The application does not have to remove those earlier blocks for this to happen.

**What follows for state.** The compaction result goes out in the API response and comes back from the client, a stateless round trip. The feature is eligible for zero data retention (ZDR); restrictions apply to Covered Models.